**The `setup` skill of the OneSignal plugin**

`setup` is the first of three skills in the OneSignal plugin for Claude Code, and a user triggers it by asking "set up OneSignal". The skill detects the platform or framework from the project, guides the user through uploading push credentials, and installs and sets up the OneSignal SDK. It also adds a verification helper that is debug-only.